Session events are the channel between an application and an agent in Claude Managed Agents (beta), and they support three kinds of interaction. Opening a stream lets the application watch the agent's work in real time. Sending events directs the session, which includes interrupting or redirecting it while it runs. Answering is the third kind: when the session pauses because it needs input, the application supplies a response.